**Briefing: status and scope of the Claude for Financial Advisors plugin**

*Subject.* Anthropic's Claude for Financial Advisors packages advisor skills (instruction-based workflows) and connectors (links to third-party systems) into one install for Claude Cowork. Its purpose is to let advisors run prepared workflows on live data from their firm's existing tools. The repository is `anthropics/claude-for-financial-advisors` on GitHub.

*Support.* The repository is a reference implementation. It is not actively maintained or monitored, and it is not accepting contributions. An issue or pull request may never get a response. The project is provided AS IS, without warranty.

*Testing.* According to the README, the plugin has been tested with nine partners: BlackRock, Charles Schwab, Addepar, Envestnet, iCapital, Orion, Wealthbox, Wealth.com and Zocks. Advisors decide which of these to connect during guided setup.

*Related plugins.* Some partners offer plugins of their own. The README said that BlackRock was launching one for Advisor Center, which would join existing plugins from S&P Global and LSEG.

*Responsibility.* The README leaves judgment, the recommendation and the advice with the advisor. Claude's part is to gather, organize, summarize, compare and present information. The plugin is described as educational and operational support, and the README states that it is not investment, legal or tax advice.